The ip-legal plugin's infringement-triage skill, published in Anthropic's claude-for-legal repository, has a trade secret mode built on three factors and two flags. The factors Claude walks are secrecy, reasonable measures and misappropriation. The flags it raises are for preemption and for reverse engineering. Like the trademark, copyright and patent modes, this one reports which way the factors cut and leaves the decision to the attorney.